# Briefing: six supporting types in the Claude Messages API

Besides its endpoints, `POST /v1/messages` for creating a message and `POST /v1/messages/count_tokens` for counting tokens, the Claude Messages API defines many supporting types. This briefing covers six.

**Containers.** `Container` holds information about the container used in the request, and it relates to the code execution tool. `ContainerSkill` is a response model that describes a skill that was loaded in a container.

**Prompt-cache diagnostics.** Two request-level objects form a pair. `DiagnosticsParam` currently carries the id of the previous response, for prompt-cache divergence reporting. `Diagnostics` supplies the explanation: it says why the prompt cache could not fully reuse the prefix of the request that `diagnostics.previous_message_id` names.

**Source content.** `ContentBlockSourceContent` is a union type, meaning that a value takes one of several listed forms. It has two members, `TextBlockParam` and `ImageBlockParam`:

```
ContentBlockSourceContent = TextBlockParam or ImageBlockParam
```

It is narrower than `ContentBlockParam`, a union that begins with `TextBlockParam`, `ImageBlockParam` and `DocumentBlockParam` and includes 13 more members.

**Document limit error.** `DocumentTextLimitExceededErrorDetails` is an error details object whose `error_code` is `"document_text_limit_exceeded"`.

A quick lookup by topic:

- Code execution container: `Container`
- Skill loaded in a container: `ContainerSkill`
- Previous response id for cache reporting: `DiagnosticsParam`
- Reason for incomplete prefix reuse: `Diagnostics`
- Text or image content: `ContentBlockSourceContent`
- Document text limit: `DocumentTextLimitExceededErrorDetails`